The general `catch` clause in Claude for Foundation Models error handling follows the clauses for `ClaudeError`, the package's provider error type. When a `LanguageModelSession` is driven by `ClaudeLanguageModel`, the entry point of this beta Swift package, that last clause handles two groups: errors from Apple's Foundation Models framework (guardrails, context length, decoding) and transport errors.

```swift
do {
  let response = try await session.respond(to: prompt)
  print(response.content)
} catch ClaudeError.missingCredential {
  // Prompt for an API key.
} catch {
  // Guardrails, context length, decoding, transport.
}
```